**Refusing all of a linked app's requests with a zero amount**

A customer who wants every Claude API request that an app bills to them refused can set the app's monthly limit to $0 USD, the lowest amount allowed. Amounts entered in the Claude Console are whole dollars, so $50 fits and $50.25 doesn't. For a live app, the customer meets no practical ceiling on the value. The setting with this range is the app's spend cap in Linked billing, a beta feature of Claude Platform.